`ZOOM_VIDEO_SDK_NAMESPACE` is the name that C++ code uses for the namespace of the Zoom Video SDK for Windows. A file brings it in with a `using namespace` directive, or with the macro `USING_ZOOM_VIDEO_SDK_NAMESPACE` as an alternative. The API reference in the partner-built Zoom plugin (anthropics/knowledge-work-plugins) shows both forms after its list of essential headers.

```cpp
// Namespace
using namespace ZOOM_VIDEO_SDK_NAMESPACE;
// Or use macro
USING_ZOOM_VIDEO_SDK_NAMESPACE
```